**Viewing versus changing a channel's Claude setup**

Being a full member of a channel, and being signed in to the organization's Claude account, is enough to look at how Claude is set up in that channel. How much the person may alter is a separate matter, decided by the organization's own setup. The place where these rules apply is Claude Tag's Configure page, reached through the Configure link under any Claude reply.